**Reviewing a colleague's change to our self-hosted Claude Managed Agents settings. They wrote `mcp.example.com:443` in the allowlist. Is the port just noise?**

It's doing real work if that host runs anything besides the Model Context Protocol (MCP) server. An entry in `mcp.allowed_hostnames` that has no port leaves every port on the host open to agents: anyone who can save an agent can point it at whichever port they choose. So whenever the host also runs other services, the entry should carry the port, exactly as your colleague wrote it:

```yaml
mcp:
  allowed_hostnames:
    - mcp.example.com:443
```

Keep the port in, and apply the change after the settings file is updated.